`knowledge` is one of the tool categories (named groups of pre-built tools) in the breakouts of Anthropic's Python Agent SDK workshop, `anthropics/agent-sdk-workshop`. It contains two tools, `search_knowledge_base` and `read_document`, and it reads from two files, `knowledge_base.json` and `documents.json`. The category is useful for any agent that cites internal docs. A breakout turns it on in `config.py`.

```python
TOOL_CATEGORIES = ["knowledge"]
```